**Q: I assume pausing an agent on self-hosted Claude Managed Agents just freezes everything, and unpausing resumes exactly where it was. Right?**

No, a pause is destructive to sandboxes, the environments where sessions run their commands. Pausing ends the sandboxes of the agent's sessions, including sessions that were idle. It also ends the sandboxes of coordinators' sessions where the agent is running a command. A coordinator is an agent that lists other agents as subagents, so a pause can reach beyond the paused agent's own sessions.

Unpausing doesn't restore what those sandboxes held. Their processes, their logs, and any files outside a `/workspace` volume don't come back. If a session had a background process running or wrote files elsewhere, expect them to be gone after you unpause.